**How the color flags rank against `NO_COLOR` and `FORCE_COLOR`**

`--no-color` disables colored output in `ant`, the Claude API's CLI, and `--color` enables it. With neither flag, standard output gets color only if it is going to a terminal. Against environment variables the ranking is uneven: both flags beat `NO_COLOR`, and neither beats `FORCE_COLOR`.

```bash
NO_COLOR=1 ant models list --format json --color
```

This command prints in color, since the flag overrides `NO_COLOR`.